**A launch checklist with a missing row**

Before opening a grant-writing assistant to its member charities, a nonprofit network's developer fills in a readiness checklist. Peak traffic comes to 40 new jobs and 300 status checks a minute, so she ticks the capacity box and moves on. A reviewer asks whether those two figures are the whole picture.

They are only part of it. The assistant uses Claude Managed Agents (beta), whose endpoints allow each organization 300 create requests per minute (agents, sessions, environments) and 1,200 read requests per minute (retrieve, list, stream). Her traffic clears both. Organization-level spend limits and usage-tier rate limits also apply to Managed Agents, on top of those endpoint limits.

The checklist therefore needs two more rows: the organization's spend limit, and the rate limits of its usage tier. Being under 300 and 1,200 settles neither one.